**Wrapping an Anthropic PHP SDK call in a custom OpenTelemetry span**

*I started a span with `startSpan()` before calling Claude. Is that the full pattern, and where should cleanup go?*

Starting the span is only part of it. Get a tracer from `OpenTelemetry\API\Globals`, start the span, and activate it, which returns a scope. Make the Anthropic PHP SDK call in a `try` block, then detach the scope and end the span in `finally`:

```php
use OpenTelemetry\API\Globals;

$tracer = Globals::tracerProvider()->getTracer('my-service');
$span = $tracer->spanBuilder('summarize_issues')->startSpan();
$scope = $span->activate();

try {
    $message = $client->messages->create(
        maxTokens: 1024,
        messages: [['role' => 'user', 'content' => 'Hello, Claude']],
        model: 'claude-opus-5-6',
    );
} finally {
    $scope->detach();
    $span->end();
}
```

Here `$client` is an `Anthropic\Client`. Placing the cleanup in `finally` means it runs even when the Claude API call throws.